**Query self-improvement in Text to SQL**

Query self-improvement is a technique from the Claude Cookbook guide "Text to SQL with Claude" (September 23, 2024). Text to SQL means converting a question in natural language into a SQL query. In the self-improvement loop, the SQL that Claude writes is executed against the database. If it fails, the error message and the failed query go back to Claude with a request for a corrected version, up to a `max_attempts` limit. According to the guide, this loop makes a Text to SQL system far more reliable for real-world applications.